Each provider authenticates a GitLab pipeline differently. Google Cloud's Agent Platform relies on Workload Identity Federation from GitLab to GCP, Amazon Bedrock on GitLab-to-AWS OIDC together with an IAM role, and the Claude API on a masked CI/CD variable called `ANTHROPIC_API_KEY`. Configuring that access opens the manual setup of Claude Code for GitLab CI/CD, a beta integration. Manual setup is the recommended path for production, and it also serves those wanting more control or an enterprise provider.